A freelance developer has agreed to build a tool that listens to a client's Zoom meetings. Before quoting the job, she wants one document that lists the data a meeting can deliver and the format of each kind.

The partner-built Zoom plugin for Claude has such a document. The plugin lives in the GitHub repository anthropics/knowledge-work-plugins, under `partner-built/zoom-plugin`, and it helps with planning, building and debugging Zoom integrations. Its RTMS skill includes the reference file `skills/rtms/references/media-types.md`, titled "RTMS - Media Types".

That file documents the data formats for five kinds of Zoom RTMS stream: audio, video, transcript, chat and screen share. It lists the numeric value of each media type and the available options, such as audio codecs, video resolutions and transcript language IDs. It also gives example JavaScript configurations and event handlers built on `RTMSManager`.